# Decision guide: does Claude for Google Workspace meet your Enterprise controls?

Claude for Google Workspace, the Claude sidebar in Google Docs, Sheets, and Slides, is in beta. Some standard Claude Enterprise controls apply to it and others do not. Find the requirement that matches yours.

**You need to retrieve session records.** This is supported on Enterprise plans through the Compliance API, which returns prompts, responses, tool calls, and the edits Claude made. It uses the same endpoints and Compliance Access Keys as Claude for Microsoft 365.

**You need stored data encrypted under your own key.** Customer-managed encryption keys (CMEK) are supported for Enterprise. Conversation data that Anthropic stores is encrypted under the customer's key, and no extra configuration is required.

**You need audit data in your own collector.** OpenTelemetry audit export is supported. If a Claude admin has configured a custom OpenTelemetry collector for Office agents in Organization settings, sessions from all three apps send it the full audit trail, including prompts and tool inputs and outputs.

**You need inference through a third party.** Amazon Bedrock, Google Cloud Vertex AI, Azure AI Foundry, and LLM gateways are not supported in this beta, which requires a Claude account sign-in. Claude for Microsoft 365 does support these platforms.

**You need a custom retention period.** The extension does not inherit your organization's custom retention settings. Inputs and outputs are deleted from Anthropic's systems within 30 days, except as described in the help article "How long do you store my organization's data?".

**You need Zero Data Retention (ZDR).** It is not available, and standard retention applies. With third-party inference unsupported, no zero-retention deployment path exists for the extension today.

**You are a HIPAA-ready organization.** The extension is not covered. Do not use it with protected health information.